**The exit ticket in a social studies lesson**

A social studies lesson built by Anthropic's `k12-lesson-plan-creation` skill (repository anthropics/k12-teacher-skills) ends with an exit ticket, a task in which students answer the lesson's supporting question with evidence from the sources. The supporting question is the narrower question that one lesson investigates within a unit.

The form of the ticket changes with the grade band. Students in K–2 produce a drawing with 1–2 sentences, dictated or written, or the class holds a discussion and the teacher records the responses. In grades 3–5 the ticket is one paragraph in the claim-evidence-reasoning structure. Grades 6–8 write a short constructed response of 1–2 paragraphs that rests on evidence and may include a claim with two pieces of evidence. For grades 9–12 the skill asks for a claim with cited evidence and reasoning that acknowledges complexity, sized to the minutes remaining.

Claude stores the ticket in the `shared` object of `lesson.json`, the file that the lesson's documents draw their content from. The entry `shared.exit_ticket` has this form:

```
{student: <exit-ticket prompt>, teacher?: <collection note>}
```

In the lesson plan, the exit ticket is pulled in first and a `cards` block follows it. That block holds the three sort entries, which use standard labels and explicit criteria.

Students meet the ticket in the last of four sections of the `student_materials` document. They pass through "Supporting question" (a student-task callout), "Sources" (source A and source B) and "Analyze the sources" (each question with an answer box, then a page break) before reaching this section:

```
"Make your claim"        group[ from_shared:exit_ticket, answer_box ~180pt ]
```

Here `from_shared` pulls the registered prompt onto the page, and the answer box is about 180pt.